Two colleagues at a bookshop chain are porting an inventory agent from TypeScript to Python. Hana needs to know which setting tells the agent to return data in a fixed shape, and whether it looks the same in both languages.

The setting controls structured outputs in the Claude Agent SDK. It is called `outputFormat` in TypeScript and `output_format` in Python. In both, it takes an object with two members: `type`, set to `"json_schema"`, and `schema`, a JSON Schema object that defines the output structure.

```typescript
const options = {
  outputFormat: {
    type: "json_schema",
    schema: { type: "object", properties: { title: { type: "string" } } }
  }
};
```

```python
options = ClaudeAgentOptions(
    output_format={
        "type": "json_schema",
        "schema": {"type": "object", "properties": {"title": {"type": "string"}}},
    }
)
```

Hana passes these options to `query()`. On success, the result message's `structured_output` field contains validated data matching the schema.